**`/verify` records its own recipe**

Claude Code's bundled `/verify` skill, which builds and runs your app to confirm a code change, can record its own recipe. When it has to build and drive the app without a recorded recipe, it writes what worked to `.claude/skills/verify/SKILL.md` at the repo root, or in the touched package directory in a monorepo. At the repo root, the recorded skill replaces the bundled `/verify`. Claude edits the file only when it steered a run wrong, such as a failed command or a missing step, so you can commit it without per-session diffs.